To study sampling, roots, or log and progress notifications in the Model Context Protocol (MCP), a learner can use Claude Academy, which treats each of these three subjects twice: once in a topic lesson and again in the walkthrough that follows. The lesson on notifications, for example, leads into "Notifications walkthrough". All three pairs sit together in "Core MCP features", a section of the course "Model Context Protocol: Advanced Topics".